Finding an old brief again depends on having saved it in a known spot. In Claude Cowork, that spot is either a project or a working folder in the desktop app, and it gives Claude a location to read from, edit in, and save to. The user makes the selection in the chat bar while setting up `/brief`, the briefing skill from the Legal plugin.